**The same image error shows up in Claude Code on every message now, even plain text ones. Am I doing something wrong?**

Possibly not. When an image error such as `Image was too large` or `image dimensions exceed max allowed size` keeps returning, update Claude Code, because older versions had bugs that made these errors repeat.

One matches what you describe: before v2.1.166, a pasted image could stay in the conversation, and the same error then came back on each later message. Versions before v2.1.299 had other causes of repeated image errors in long conversations, including removing the wrong image. After updating, resize images before pasting so they fit the API's size and dimension limits.